**Why does compacting a message thread mean creating another thread?**

*Q: I expected threshold compaction to shrink my Claude message thread in place. A colleague says I need a brand-new thread each time. Really?*

A: Your colleague is right, for two reasons. A message thread is append-only, so a summary can't be substituted for its earlier turns. And the API doesn't store the response containing the `compaction` block, so appending that response and carrying on isn't possible either. You take the summary and create a new thread from it. One warning if you use async tools: the new thread can't accept results that arrive later from a tool call still running, so check for those first. Both features are beta (`message-threads-2026-08-12`, `compact-2026-01-12`), and the combination is available on the Claude API, Claude Platform on AWS, and Claude in Microsoft Foundry.